**Which file can hold Claude Code worktree options?**

A team can put its git worktree preferences in the project's `.claude/settings.json`, a developer can keep them in `.claude/settings.local.json` or `~/.claude/settings.json`, and an organization can deploy them through managed settings. All of these work for `baseRef`, `symlinkDirectories`, `sparsePaths`, and `bgIsolation`, because Claude Code's `worktree` object has "any file" scope. Choosing the worktree folder for Desktop SSH sessions works differently: that sub-key, `worktree.location`, can be placed only in the user file, `~/.claude/settings.json`, on the remote machine.